**`anthropic-ratelimit-requests-*` headers on the Compliance API**

The `anthropic-ratelimit-requests-*` headers report the Claude Compliance API's shared request budget once the API key authenticates:

- `anthropic-ratelimit-requests-limit`: the per-minute request budget.
- `anthropic-ratelimit-requests-remaining`: the budget left in the current window.
- `anthropic-ratelimit-requests-reset`: the RFC 3339 timestamp at which the window resets and the full budget returns.

They let a client throttle before it receives a 429. Responses from Security posture, and from the remote session list with `order_by=updated_at`, can report their own limit instead.